`code-migration-kit-with-claude-code`, hosted on GitHub at anthropics/code-migration-kit-with-claude-code, is a public kit of prompts, templates and scripts for large-scale language migrations. It is separate from the Code Modernization plugin for Claude Code, which is the guided, command-driven workflow running from discovery through plan, build and proof. The plugin's README says either or both can be used.